**`builtinBrowserAllowedDomains` under a `block` policy**

`builtinBrowserAllowedDomains` gained more reach in Claude Desktop v20.12914.0 (2026-12-31) for third-party (3P) deployments. Where `builtinBrowserDefaultDomainPolicy` was `block`, Claude could open the sites on that list in the built-in browser even if `allowedEgressHosts` left them out. Administrators were told to check the list before updating. A site could be kept closed in two ways: by removing it from `builtinBrowserAllowedDomains` or by adding it to `builtinBrowserBlockedDomains`.